Nadia runs a small online shop that sells hand-dyed yarn, and she already uses Claude for much of her weekly planning. She keeps switching over to Google's tool for her product listings to check on problems, and she wonders whether she could handle that work from inside Claude instead.

The Claude marketplace lists a plugin for this purpose, called Google Merchant Center by Markifact. Its listing describes three kinds of work it brings into Claude: fixing, managing and reporting on Google Merchant Center. To start, Nadia opens the plugin's page in the marketplace at claude.com/marketplace/plugins/google-merchant-center-by-markifact and selects "Add to Claude". The plugin comes from Markifact and appears among the partner listings that Claude's marketplace presents.